The QuickDesign skill's quick checklist (anthropics/claude-plugins-community) is a scan of about 5 seconds that Claude runs on an edited image before showing it for approval. Hands need five fingers each, wrists connected to forearms, a natural curl, and no doubling or floating. Eyes must be a matching pair with intact pupils and symmetric brows. Ears number two, are symmetric, and carry matching jewelry if any. The mouth has natural lips and unbroken teeth. Held objects have logical contact points and don't phase through. Extra arms, doubled features, floating limbs and surreal artifacts are ruled out unless explicitly requested.